Eleven entries made up the language list that Anthropic published on July 23, 2026, with Spanish appearing twice, as Spanish (Latin America) and Spanish (Spain). The others were English, French, German, Hindi, Indonesian, Italian, Japanese, Korean and Portuguese (Brazilian). Anthropic's stated aim was to let people talk with Claude in the language they think in, changing partway through a conversation if they wish. All plans had access to these languages in Claude's voice mode.